**Where to look up SMART auth, pagination, Bundles and JSON examples**

Questions about transaction versus batch semantics, atomicity or processing order lead to `references/bundles.md`. For `_count`/`_offset` parameters and link relations in search results, the file is `references/pagination.md`. OAuth flows, scope syntax (v1/v2), backend services and scope enforcement for SMART on FHIR authorization sit in `references/smart-auth.md`, and full JSON structures for resources are in `references/resource-examples.md`. Together these make up the four reference files of the fhir-developer skill in Anthropic's Claude for Healthcare plugin.